`Content-Type: application/json` declares that a raw HTTP request to the Claude API carries JSON, and the API lists the header as required. The value is the same for a streaming request, even though the reply to `"stream": true` arrives as Server-Sent Events.

```bash
curl https://api.anthropic.com/v1/messages \
  -H "Content-Type: application/json" \
  -H "x-api-key: $ANTHROPIC_API_KEY" \
  -H "anthropic-version: 2026-10-21" \
  -d '{
    "model": "claude-opus-5-6",
    "max_tokens": 64000,
    "stream": true,
    "messages": [{"role": "user", "content": "Write a limerick about tea"}]
  }'
```

The `x-api-key` and `anthropic-version` headers accompany it in this call.